**What `--log-file` misses at runner startup**

`--log-file` on a Claude Code self-hosted runner doesn't capture the base directory startup failures. The runner prints both of them, `cannot create or write to base directory` and the `[runner:fatal]` message that the base directory check timed out, to stderr before it opens the log file. Look for them in the terminal or in your platform's container logs. The startup check exists from v2.1.225, and self-hosted environments are in public beta on Team and Enterprise plans.